A small admin page at a yacht-charter agency is supposed to edit only the container that holds the booking agent's logins. During review, a colleague asks whether that permission reaches any further.

It does. The container is a Claude Managed Agents vault, and on Claude Platform on AWS the `UpdateVault` IAM action authorizes all of these routes:

```text
POST   /v1/vaults/{id}
POST   /v1/vaults/{id}/credentials
POST   /v1/vaults/{id}/credentials/{id}
POST   /v1/vaults/{id}/credentials/{id}/archive
DELETE /v1/vaults/{id}/credentials/{id}
```

A role holding `UpdateVault` can therefore add, change, archive and delete the credentials inside a vault, in addition to updating the vault.

Reads work differently. `GET /v1/vaults/{id}/credentials` and `GET /v1/vaults/{id}/credentials/{id}` both use `GetVault`. `ListVaults` authorizes `GET /v1/vaults` and does not cover listing credentials, so a page that shows them needs `GetVault`.